**Recording a command or URL without contacting it**

In most MCP Inspector CLI runs, a positional command or a `--server-url` value names the server to connect to. When the goal is to save a server in the Inspector's catalog of named servers, those same arguments become the description of the new entry, and no connection is made. This reading applies under `--method servers/add`, where `--server` supplies the entry's name.

```bash
mcp-inspector --cli --server-url https://api.example.com/mcp --method servers/add --server my-server
```